SPIFFE is the CNCF standard for issuing identity to workloads, and SPIRE is its open-source reference implementation. Several commercial products issue SPIFFE-conformant identities as well. Through Workload Identity Federation (WIF), Anthropic lets a workload holding a SPIFFE identity authenticate to the Claude API. Federation is open to any SPIFFE implementation that emits JWT-SVIDs (signed JSON Web Tokens carrying the workload's SPIFFE identity) in an OIDC-compatible form, so SPIRE is one supported issuer among several.